Cost cuts are moving a hiking-trail app's review summarizer off Kubernetes and onto a single virtual machine. Its identity was tied to a namespace and a service account, and the new host has neither.

A workload that calls the Claude API through Workload Identity Federation with SPIRE needs a registration entry, which maps selectors (runtime properties of the workload) to its SPIFFE ID. The selectors depend on where it runs. A Kubernetes pod typically uses namespace and Kubernetes service account:

```text
-selector k8s:ns:inference -selector k8s:sa:worker
```

Outside Kubernetes, host-level selectors take their place, such as the Unix user ID:

```text
-selector unix:uid:1000
```

The `unix:path` selector is also available, with one condition: it requires `discover_workload_path = true` in the SPIRE Agent's unix workload attestor configuration.